The inbox-manager skill in Anthropic's Small Business plugin has an explicit rule for cold sales pitches. Claude is told to file them as "Handled," the bucket for mail such as receipts and newsletters that is reported only as a count. It should neither draft a reply to a pitch nor surface it to the owner. The skill's reasoning is that owners get dozens of these pitches and every one surfaced costs credibility.